**Review format order in `/claude-api build-eval`**

The review format in the `/claude-api build-eval` workflow is where a Claude app's proposed eval inputs are shown for approval. A markdown file is the default. If the cases already have the row shape the eval uses for its results, running the report builder and handing over `report.html` is the alternative. Ahead of both comes anything the reviewer already uses for prompts and transcripts, such as an existing viewer, a notebook or a markdown convention. The aim of that preference is that the inputs actually get read.